A team lead has an agent in his Claude Code plugin that should be demanding on the production codebase and relaxed on prototypes. He wants one agent definition that picks up each project's preference.

The plugin-settings skill in Anthropic's plugin-dev toolkit shows that an agent can reference settings in its instructions. The agent is told to check for the plugin's `.local.md` file and, if it is present, to parse the YAML frontmatter (the settings block between `---` lines) and adapt to its fields:

```markdown
---
name: configured-agent
description: Agent that adapts to project settings
---

Check for plugin settings at `.claude/my-plugin.local.md`.
If present, parse YAML frontmatter and adapt behavior according to:
- enabled: Whether plugin is active
- mode: Processing mode (strict, standard, lenient)
- Additional configuration fields
```

In the production project's file he sets `mode` to strict, and in the prototype's file to lenient.